**Q: Claude read our code through the GitHub integration and wrote up an analysis. Since it saw the real files, can my team skip discussing it and treat that as the final word?**

Treating it as final isn't the recommended use. Analysis of code added to a Claude project through the GitHub integration is best combined with human expertise, and it should serve as a starting point for team discussion. Bring the write-up to the people who work on the code and talk it through with them. It helps to remember what Claude had available: the integration retrieves file names, file contents, and branch content, and in a project Claude reads the files and folders you selected. It does not see commit history, pull requests, issues, or repository metadata.